**Connectors in the Claude Desktop Code tab**

Connectors are MCP servers with a graphical setup flow, available in the Code tab of the Claude Desktop app for linking external tools. Once a tool is connected, Claude can interact with it directly: it can read your calendar, send messages, and create issues. To find out what is set up, ask Claude which connectors are configured in your session.